**Nothing renewed on day one, as expected**

A brand-new server certificate on a Claude Enterprise MCP tunnel has far more than 30 of its 90 days left, so a first manual renewal attempt on Docker Compose logs this line:

```text
server certificate not yet due for renewal; skipping
```

That is the expected result of the single test you perform before scheduling. It applies unless you use your own server certificate. The command under test, with your deployment directory's path filled in, is the setup component's `renew-cert`:

```bash
cd /path/to/mcp-tunnel && docker compose run --rm -T setup renew-cert --output=dir:/data --renew-before=720h
```